# Memo to a new teammate: before you touch the subagent tool

You asked whether to rewrite the description of the tool that lets our Claude Fable 5.2 agent start subagents, the helper agents it hands work to. Work through these questions in order.

**1. Is there over-delegation at all?** A changed description is justified only if the model starts more subagents than our tasks need. It does the most good when the harness already invites delegation and subagents account for a large share of token use. If the tool is described plainly and nothing else in our prompts requests delegation, a new description is probably unnecessary.

**2. Are we asking for it somewhere else?** Search the system prompt, the skills, and the agent files for lines telling the model to delegate. Review those first, ahead of any work on the tool description.

**3. If you still need new text, does it cover three points?** It should tell Claude Fable 5.2 how much a subagent adds to what a session costs. It should say when delegating is worth it and when it isn't. It should explain how to brief a subagent once the model starts one. Write it for our requirements, and adjust the conditions under which it tells the model to delegate.

**4. Is it still delegating too much?** Expand the part about what a subagent costs in our harness, then test the change. Anthropic compared two descriptions at `high` effort, and the longer one, focused on cost, brought the number of subagents down to roughly half that of the shorter one.

Roll out any of these edits in new conversations only. Resuming a stored Claude Fable 5.2 conversation after changing `system` or `tools` can fail the prefix check, and a request that fails it gets a 400 error.